Server tools and MCP connector tools are run by the Claude API, and a developer who has set up only the Anthropic SDK's OpenTelemetry tracing (SDK tracing) will not see them in traces. The separate model runs inside one request are missing from that setup too. Getting these three things into an observability platform calls for API tracing, the tracing that comes from the Claude API, whether by itself or next to SDK tracing.